The tax-prep skill in Anthropic's small-business plugin requires a ledger. Any of five will do, whichever is connected: MYOB, NetSuite, QuickBooks, Xero, or Zoho Books. Without one, the skill tells Claude to ask for a P&L export and a payee-level payment export before starting. It also uses Gusto, PayPal and Stripe when they are connected, and CSV upload otherwise.